**`GroupRetrieveResponse` and `GroupListResponse` (Claude Compliance API)**

`GroupRetrieveResponse` and `GroupListResponse` are the two response objects defined on the Groups page of the Claude Compliance API reference. The first appears under the heading Group Retrieve Response and the second under Group List Response. Both are marked as type `object`, and both carry an identical description: "Group information for compliance responses."

```
GroupRetrieveResponse object
GroupListResponse object
```